**Exercise: count the runs in a combinations table**

*Setting.* A measured latency search is weighing changes to a Claude API workload on its eval. Three configurations (settings of model, effort and thinking) were carried forward from the sweep. The single-change measurements ended as follows:

- A and B were kept, costing neither quality nor money.
- T was kept but costs money, making it a trade.
- U and V are "can't tell": their seconds fell within the noise. U's point estimate is favorable and V's is not.
- L was sized from the logs.

*Question.* How many cells does the results table have?

*Solution.* A "can't tell" change remains in play where its point estimate is favorable, which admits U and leaves out V. L is excluded because log-sized changes aren't crossed. The combinations, or sets of changes switched on together, are therefore:

1. Everything off
2. A + B
3. A + B + T
4. A + B + U

T and U join the non-trade set one at a time. All four combinations run on all three configurations, since a measurement taken on one Claude model is only an estimate for another. The single table holds 4 x 3 = 12 cells.

*Follow-up 1.* Suppose A is per-message effort. Its levels are not copied unchanged across the table: for each configuration they are reset to the effort levels that configuration accepts.

*Follow-up 2.* Suppose B is message threads, which stop the conversation from being re-sent, and A is something a message thread excludes. A + B can then never be one combination. Changes that can't run together are placed in alternative combinations, so one set carries A and another carries B, and the count has to be redone.